The catch-up skill in the Bondery plugin for Claude briefs the user on a single person ahead of a meeting, a call or a catch-up. To build that briefing it reads the person's identity, recent interactions, important dates, relationships, groups and tags. The skill is read only. Bondery itself is listed as a personal relationship manager (PRM).